When a status line program fails to run in Claude Desktop on 3P, the log gives the reason, which may be the file's location or permissions. Windows accepts only `.exe`, `.ps1`, `.cmd` and `.bat` files inside a Program Files folder on the Windows drive. macOS and Linux accept a program or executable `#!` script outside `/home`, `/net` and `/Volumes`, with root owning the file and all its parent folders and no write access for group or others. Users must be unable to alter the file. Its full local path goes in the mandatory `command` attribute of `sessionStatusLine` (since 4.4212.0).